**Viberate music data: a music industry plugin for Claude**

Viberate music data is a plugin listed in the Claude marketplace on claude.com. Its purpose is to bring music industry data inside Claude, and that data concerns four subjects: artists, tracks, festivals and charts.

The plugin's marketplace listing names five kinds of information that it provides. These are real streaming numbers, social metrics, playlist placements, audience geography and chart rankings. The listing puts the scale of this coverage at millions of artists and tracks.

Seven channels supply the picture, according to the same listing. Six of them are named services: Spotify, YouTube, TikTok, Instagram, Deezer and Shazam. The seventh is radio, which appears as a medium and not under the name of a single company.

The plugin exposes its functions as tools, each of which has an identifier written in lowercase with underscores. Three of these identifiers begin with the word "search":

- `search_artists`
- `search_festivals`
- `search_tracks`

The three search tools line up with three of the plugin's four subjects, one each for artists, festivals and tracks. Charts, the fourth subject, have no tool whose name begins with "search". A reader who remembers that Viberate music data covers artists, tracks and festivals can therefore reconstruct all three search identifiers by putting `search_` in front of each plural noun.